**Changing one policy without losing the custom tool**

Imagine an agent with the built-in toolset and a custom tool named `lookup_order`. You want a stricter policy on `write`, so you send only the edited toolset entry. The custom tool is now gone, because Claude Managed Agents (beta) does not merge entries. The fix is to resend every entry you still want. Both an agent update and a tools update on an `idle` session replace the entire `tools` array, called `Tools` in the C# and Go SDKs.